**`startMedia()` in the Session Join Pattern**

`startMedia()` is the function that the Zoom plugin's web Zoom Video SDK example runs after joining a session. It starts video on the media stream, attaches the user's own video at `VideoQuality.Video_360P`, appends the returned element to the page, and then starts audio. Video and audio each have their own try/catch block, so a failure in the video part does not prevent the audio call.

```javascript
try {
  await stream.startVideo();
  const currentUser = client.getCurrentUserInfo();
  const myVideoElement = await stream.attachVideo(
    currentUser.userId,
    VideoQuality.Video_360P
  );
  document.getElementById('my-video')?.appendChild(myVideoElement);
} catch (error) {
  console.error('Failed to start video:', error);
}

try {
  await stream.startAudio();
} catch (error) {
  console.error('Failed to start audio:', error);
}
```